"How do I tell which small group a vote came from, and also which conference session it belongs to?" asks an event engineer writing a polling app for Zoom. The Zoom Apps SDK offers two identifiers, described in the breakout room guide of the Zoom plugin for Claude.

The first, `meetingUUID`, is unique per room and changes when a user moves to a breakout room, so it identifies the group. The second, `parentUUID`, is the original meeting's UUID. It is available in breakout rooms and links all of them to the main meeting, so it identifies the session. The engineer reads both and stores them with each vote:

```javascript
const { meetingUUID } = await zoomSdk.getMeetingUUID();
const context = await zoomSdk.getMeetingContext();
const parentUUID = context.parentUUID || meetingUUID;
```

The fallback on the last line is there because `parentUUID` is null in the main room.